A ski resort's concierge app, written in Java, sends every Claude request through one helper that always calls `client.messages()`. The team now wants Claude to reach lift-status tools on an MCP server, and the developer needs to know whether that helper still fits.

It does not fit this feature. In the Anthropic Java SDK, a feature's status decides the client path: beta features go through `client.beta().messages()`, and non-beta features go through `client.messages()`. The MCP connector is beta, so those requests need the beta path and types from `com.anthropic.models.beta.messages`.

The helper can stay for other tool features. The memory tool, tool search, web search, strict tool use and programmatic tool calling are all non-beta and use `com.anthropic.models.messages`. Each package defines its own `MessageCreateParams`, so the import has to match the path being called.